# Scheduled tasks and admin controls in Chat and Cowork unified

Scheduled tasks deserve separate attention when an Enterprise admin configures the new unified Claude experience, labeled Chat and Cowork unified in settings. Several controls in Organization settings treat them differently from an ordinary conversation.

The first is a gap. *Always allow for connector tools* governs standing approvals: when it is off, a member can't approve a connector tool once and for all, and Claude asks on each use. An admin might assume this restrains scheduled work too, but scheduled tasks are outside its scope, as are tasks on a member's computer running in Automatically approve mode. The way to limit a tool in scheduled tasks in the cloud is the connector policy for that tool, set to Needs approval or Blocked. A scheduled cloud task may then wait for approval or finish without the tools that are on Needs approval.

The second control reaches scheduled tasks directly. *Allow "Skip all approvals" mode* determines whether users can let Claude act without asking, which includes using tools, editing files and browsing websites. In the unified experience it applies specifically to scheduled tasks and to the built-in browser, and turning it off removes that option.

The third concerns local machines. Members can link a computer through the Claude desktop app. When *Computer access* is off, scheduled tasks can't use that linked computer, and neither can web or mobile tasks.

Consider an admin who wants a nightly cloud task never to call a particular connector tool. Turning off Always allow for connector tools would not achieve this, whereas setting the tool to Blocked would.